**Ralph Loop on Windows prints `execvpe(/bin/bash) failed: No such file or directory`. Wrong bash being picked up?**

That matches the issue the Ralph Loop plugin's README describes. The plugin's Stop hook, the bash script that blocks Claude Code's exit and feeds the same prompt back, needs Git for Windows. If `bash` resolves to WSL bash instead of Git Bash, the hook fails with errors like these two:

```
wsl: Unknown key 'automount.crossDistro'
execvpe(/bin/bash) failed: No such file or directory
```

The README offers both messages as examples of this failure and notes that WSL bash is often misconfigured. Its workaround is to edit the cached plugin's `hooks/hooks.json` so that the hook command calls `C:/Program Files/Git/bin/bash.exe` explicitly.